**Q: One of my MCP servers asks the user for input mid-task, but in my TypeScript Agent SDK app the request just gets declined. How do I answer it?**

That request is an MCP elicitation, and the option for handling it is `onElicitation`. When you don't provide this callback, unhandled elicitation requests are declined automatically, which matches what you are seeing.

Add it to the `Options` object for `query()`. Its type is:

```typescript
(request: ElicitationRequest, options: { signal: AbortSignal }) => Promise<ElicitationResult>
```

The SDK calls it when an MCP server requests user input and no hook handles the request first. Your function receives the `ElicitationRequest` along with an `AbortSignal`, and it resolves to an `ElicitationResult`. If a hook already handles a given request, your callback isn't called for that one.